The icd10-cm-skill, an ICD-10-CM coding skill in Anthropic's Claude for Healthcare plugin, tells Claude not to infer details that a clinical note doesn't state. It names chronicity, severity grades, laterality, episode type and diabetes-complication links. Its example is an ulcer: a code with a severity character, such as L97.x1x "limited to breakdown of skin", requires the note to actually stage the depth. Without that staging, Claude is to use unspecified severity, L97.x19.